Building a spending dashboard for forty developers who use Claude Code through a cloud account, Marcus wants one panel for the background checks on shell commands. So far he has been estimating the number in a spreadsheet.

Those checks are auto mode's classifier requests, which Claude Code sends itself when the server's checks don't reach a session. On v2.1.326 and later, OpenTelemetry totals include them for credentials such as an API key, cloud account, or Enterprise `/login` sign-in.

In the cost and token metrics, Marcus filters for `"auxiliary"` in the `query_source` attribute and groups by the `model` attribute. He then reads the group for the classifier's model, Claude Sonnet 5 by default. The result also includes any other `"auxiliary"` usage of that model, so the panel isn't limited to classifier requests.